Creating a user profile, looking one up and enumerating the existing ones are three separate operations in the Claude API Java SDK, and none of them is a beta call. They are `create(...)`, `retrieve(id)` and `list()`, all reached through `client.userProfiles()`. Once a profile id has been returned, a message request carries it by way of the `userProfileId` call on `MessageCreateParams`:

```java
.userProfileId(id)   // id returned by client.userProfiles()
```